# Incident review: the Stop button that didn't stop an export

**System:** an internal reporting app on Claude Managed Agents (beta, header `managed-agents-2026-04-01`), with sessions created with async tools. For one tool call, the app's own worker runs a long export and later sends the result as the call's answer.

## What happened

1. A `session.error` event appeared on the stream, yet the session's status stayed `running`. The dashboard flagged this as a hang.
2. A user pressed Stop. The app sent one request holding a `user.interrupt` event and a `user.message` event that explained the cancellation. At that point the session was at `requires_action`, with calls needing the app's answers, and the request got a 400.
3. An engineer resent the interrupt alone, and it went through. The export call then showed an error result that the app hadn't sent, while the worker kept exporting.

## Findings

**Step 1 wasn't a hang.** Many errors stop the agent but leave its scripts open, and `running` is the expected status while scripts are open. An interrupt ends them.

**Step 2 was our bug.** At `requires_action`, the API rejects a `user.message` that shares a request with `user.interrupt` or with `user.define_outcome`.

**Step 3 was the server closing the call** at the interrupt. The same kind of result also appears for denied calls and for built-in or MCP calls that fail. The export ran in our worker, so ending it was the job of our code.

## Changes

- Stop now sends the interrupt in its own request.
- The app answers the calls before it defines an outcome.
- When a call gets an error result that we didn't send, the worker cancels any work for that call that must not continue.